**`max_tokens` truncated a tool call, and then a job reported back**

Claude's response stops partway through a tool call because of `max_tokens`, so the application leaves it out of `messages`. A result for an async job then arrives. It goes into the `user` message sent last, and since that message has no block for this call, adding it is all that's required. An answer to a `wait` call already there stays, because it records how that wait ended. Replacement questions arise only when the call already has a block, as the Claude API allows a single result per call in a message.